To tell whether an uploaded file has an expiry, Python code can test for `None`, which marks a file without one. That value is what `client.files` gives when no beta header is sent, on Anthropic SDK 0.124.0 and up. Under the `files-api-2025-04-14` header, the API leaves the value out of its response unless an expiry exists. The Claude Files API field in question is `expires_at`.

```python
uploaded = client.files.upload(file=Path("report.pdf"))
if uploaded.expires_at is None:
    print("No expiry")
```